The project tracker that Diego's engineering team uses shows nothing useful until he logs in. He wants Claude's help with the tickets that appear on his own screen, and he doubts that Claude can work with anything past the login page.

The built-in browser in Claude Desktop on third-party (3P) allows it, on one condition: Diego has to approve the site. 3P is the version of Claude Desktop that sends model inference through a provider the organization configures. According to Anthropic's Claude changelog of Sep 17, 2026, after a person approves a site, that person can work with Claude on the site's pages as they appear to them, including pages behind their sign-in.

Once an admin has turned the browser on, Diego signs in to the tracker in the Browser pane and approves the site. He can then work with Claude on the ticket pages he sees.